**Finding an issue after it has been finished**

An operations director remembers a defect that her team resolved last month. She cannot see it among the active items on the dashboard and needs the date it was wrapped up.

On the Quality Register page of the claude-for-manufacturing plugin, a row whose `status` is `closed` is left out of every open count. The quality register record contract has the page show it in the collapsed closed section, together with its `closed_at` value. That field is a timestamp with zone recording when the user said to close the NCR (nonconformance report), and it is required once the status is `closed`.

The director's entry is therefore in the collapsed closed section with its closing time, and it adds nothing to the open figures she reviews.